To build a per-model cost table, the developer of a tabletop-adventure generator needs to know which fields a response holds after `claude-fable-5` declines and another model answers.

Server-side fallback, a Claude API beta feature (header `server-side-fallback-2026-07-01`) that retries refused requests on another model, reports one `usage.iterations` entry per attempt. `FALLBACK_MODEL_ID` stands for the model that answered:

```json
{
  "usage": {
    "input_tokens": 412,
    "output_tokens": 264,
    "iterations": [
      {
        "type": "message",
        "model": "claude-fable-5",
        "input_tokens": 535,
        "output_tokens": 0,
        "cache_read_input_tokens": 0,
        "cache_creation_input_tokens": 0
      },
      {
        "type": "fallback_message",
        "model": "FALLBACK_MODEL_ID",
        "input_tokens": 412,
        "output_tokens": 264,
        "cache_read_input_tokens": 0,
        "cache_creation_input_tokens": 0
      }
    ]
  }
}
```

Six fields make up each entry: `type`, `model`, `input_tokens`, `output_tokens`, `cache_read_input_tokens` and `cache_creation_input_tokens`. The declined attempt comes first, with type `message`, 535 input tokens and no output. The answering attempt has type `fallback_message`, and its 412 and 264 tokens equal the top-level `usage` counts.